# Worked example: reading delivery health on an Anthropic telemetry destination

An operator manages an `anthropic_beta_telemetry_destination` with the Anthropic Terraform provider (public beta) and wants to know whether spans are reaching the OpenTelemetry collector. The answer lies in the read-only attribute `delivery_health.traces`, which reports the most recent results of span deliveries in three strings. Suppose they read as follows:

- `last_error`: `HTTP error (status 503)`
- `last_error_at`: a time on Monday morning
- `last_success_at`: a time on Monday afternoon

**What each field says.** `last_error` describes the most recent failed delivery, and `last_error_at` gives its time. `last_success_at` gives the time of the most recent successful delivery.

**Comparing the times.** The presence of an error message does not prove that deliveries are still failing, because a later success never clears `last_error` or `last_error_at`. Those two always change together. Here `last_success_at` is later than `last_error_at`, which means a delivery has succeeded since the 503.

**If fields were `null`.** A `null` in `last_error` and `last_error_at` would mean that no delivery has failed yet. A `null` in `last_success_at` would mean that none has succeeded yet.

**Other messages.** Further examples of `last_error` are `temporary DNS failure`, `TLS failure`, `timeout`, `connection failure`, `invalid address` and `redirect (status 301)`. Had the operator seen `invalid address`, two causes would be possible: a hostname that doesn't exist, or an address that isn't publicly routable.

**What the message omits.** The operator cannot read the collector's 503 response here. `last_error` never contains the endpoint's response body, a header value, a network address or TLS details.